Deduplicating and validating findings, writing tests that are missing, and proposing fixes are ways AI can assist throughout the patching process, according to Anthropic's Michael Moore. His advice, published December 18, 2026, is to try this on low-risk systems first, track how often the fixes hold, and expand only as evidence justifies it. A threat model and a sandbox, built once, feed an ongoing cycle of discovery, verification, triage, and patching, which his article "Seven security projects for defenders to start now" calls the defender's loop.